**Q: I'm browsing anthropics/commerce-agents on GitHub. What is the merchant-mcp-server folder for?**

It holds the MCP server that a hosted merchant agent calls when it runs on Anthropic's Managed Agents API (beta). The folder sits under `merchant-agent/managed-agents/`. The hosted agent connects to `merchant_mcp_server.py` over streamable HTTP, and the server exposes the merchant tools over a `MerchantBackend`, the layer that connects to the merchant's own systems. Calls therefore go from the hosted agent to the server, then to the backend, then to your systems. If you start it without supplying your own backend, it serves the mock merchant from the repository's retail example. It is a reference server, and the repository describes it as the part you replace.